The `incident-investigate` checklist in Anthropic's claude-tag-oncall plugin includes two items about whether evidence is current. "Stale feed vs healthy signal" says to read the newest point's timestamp first and to treat a stalled feed as a finding, never as "looks fine". "Blame vs still happening" says to confirm the symptom is still present before naming a blamed change as the live cause. Both point to the skill's "Digging deeper" heading for their full rules: "Confirm evidence is current before citing it" and "A blame verdict names what started it, not what is happening now".